A reader approves the sign-in on Claude's approval page, and the browser lands back on a used bookstore's wish list service. The developer's draft simply logs in whichever account has the same email address.

Signing in with Claude from a connector, a beta service, asks the authorization server for more care. It finds Claude's saved request by its own `state` and checks the callback's `iss`. It exchanges the code and validates the ID token. Then it looks for an account by `sub`, the identifier that the OAuth app gives the person, and only after that by email address. A matching address can need a login first.

One more detail affects the bookstore's stack: if the server resets the session at login, it carries Claude's saved request over to the new session.